Claude Haiku 5.5 shows "Active (latest)" as its lifecycle status. The status is listed with the model's other availability details: a release on October 7, 2026, and a retirement date of not sooner than October 7, 2027. On the Claude API the model is requested as `claude-haiku-5-5`. Lifecycle status for this and every other Claude model is tracked on the Model deprecations page.